`downloadPendingRecordings` is the batch archiving function in the Recording & Transcription guide of the partner-built Zoom plugin for Claude. It lists Zoom cloud recordings from the last 7 days, then loops over the returned meetings and archives only those whose `meeting.uuid` has not been archived yet. A cron schedule runs it daily.

```javascript
for (const meeting of response.data.meetings) {
  if (!isArchived(meeting.uuid)) {
    await archiveRecording(meeting);
  }
}

// Run daily
cron.schedule('0 0 * * *', downloadPendingRecordings);
```